The `k12-lesson-differentiation` science reference in anthropics/k12-teacher-skills tells Claude to find the conceptual prerequisite for a below-level scaffold from the DCI (disciplinary core idea) code in the Performance Expectation. It relies on NGSS (Next Generation Science Standards) DCI progressions being explicit: the same core idea appears at K–2, 3–5, 6–8 and 9–12 at increasing sophistication. The conceptual model that students built for that DCI in the prior grade band becomes the scaffold's bridge and is named as the prerequisite in the Three-Dimensional Map. The dependency is typically within- or adjacent-grade-band, not a cascading cross-grade chain.